One Google Cloud Storage bucket, tested and ready, is meant to serve all three Claude workspaces behind a chess coaching site, yet nothing links them. Passing the test or activation only prepares the bucket. Under Enterprise Frontier Safeguards (EFS, in beta), customer-owned storage keeps a workspace's Sealed Safety Data in your own bucket, and you assign that bucket workspace by workspace. Use each workspace's Data retention page in the Claude Console, or send `POST /v1/organizations/workspaces/{workspace_id}` through the Admin API.

Check the organization first. In the Console, confirm that you're in the one whose workspaces will use the bucket; with the API, confirm that your key or token belongs to it. The first successful save, create or attach makes the storage destination (External Storage in the API) undeletable, and no other Anthropic organization can then use that bucket for customer-owned storage.